Yusuf hosts a simple Model Context Protocol (MCP) server whose tools rarely change. Keeping long-lived streams open just to push change messages is more machinery than he wants, but he worries that clients will otherwise never learn about updates.

MCP proposal SEP-2549 (created 2026-04-09, Final) treats time-based freshness and server-push notifications as complementary, which leaves him two options. A server MAY provide `ttlMs`, the freshness lifetime in milliseconds, without advertising `listChanged: true` in its capabilities; the client then relies entirely on that lifetime. Alternatively, a server MAY advertise `listChanged: true` and provide `ttlMs` too. In that setup the client uses the lifetime to avoid unnecessary refetches between notifications, and a notification acts as an immediate invalidation signal. Yusuf picks the first option and can add notifications later. The proposal is a historical record, and the current MCP specification holds the authoritative requirements.